**`AssistantMessage` and `TextBlock` (Python Agent SDK)**

`AssistantMessage` and `TextBlock` are types imported from `claude_agent_sdk` that let a Python program pick Claude's text out of a `ClaudeSDKClient` response. In the `receive_response()` loop, an `isinstance` check for `AssistantMessage` selects the right messages. Their `content` holds blocks, and a block that is a `TextBlock` carries its text in `block.text`.

```python
import asyncio
from claude_agent_sdk import ClaudeSDKClient, AssistantMessage, TextBlock


async def main():
    async with ClaudeSDKClient() as client:
        await client.query("What's the capital of France?")
        async for message in client.receive_response():
            if isinstance(message, AssistantMessage):
                for block in message.content:
                    if isinstance(block, TextBlock):
                        print(f"Claude: {block.text}")


asyncio.run(main())
```